A knowledge-base agent runs scripts in its sandbox that call Notion directly and read the key from `NOTION_API_KEY`. The developer dislikes having the real key in a place where the agent could print it.

Claude Managed Agents (beta) addresses this with the `environment_variable` credential, stored in a vault that holds one user's credentials. It is keyed by `secret_name`, the name of the variable, here `NOTION_API_KEY`. The sandbox receives only an opaque placeholder. When the agent makes an outbound request, the placeholder is swapped for the real secret at egress, so the agent never sees the value.

The type suits CLIs, SDKs and direct API calls that authenticate through an environment variable, provided the client sends the secret value verbatim in the outbound request. Self-hosted sandboxes don't support it yet.